**`permission_policy` on sdk-type MCP servers**

`permission_policy` is a per-tool setting that version 0.3.301 of the TypeScript Claude Agent SDK added to sdk-type MCP (Model Context Protocol) server configs. It goes on entries in the config's `tools`, and the release gave it two values, `always_ask` and `always_deny`. The policies were applied at two points: on `initialize` and on `setMcpServers()`.

```ts
permission_policy: 'always_deny'
```